No archive call from your client is needed for the threads that a workflow run leaves behind in Claude Managed Agents (beta). A workflow run is one execution of an agent-written program, and the server opens a session thread for each of its agents as the workflow calls for it. By the time the run ends, at the latest, the server has archived each one. You can still find those threads in the thread list afterward, where the status they show is `terminated`.